Retrying a truncated answer, adding a note like "Please be concise." after a tool result, and writing the tool result in your own code share one need: the automatic append after each tool-call turn has to give way to your version of the conversation. The Claude SDK tool runner (beta), which otherwise manages conversation state for you, permits this when you change its messages from within the loop body, using the method that your language's SDK offers. The technique is called taking over message history.